# Review: a hand-built S3 bucket for EFS customer-owned storage

A team is setting up customer-owned storage for Enterprise Frontier Safeguards (EFS), a Claude Platform beta in which Sealed Safety Data goes to a bucket in the customer's cloud account. They built from the CloudFormation template in the Claude Console's **Connect storage** dialog, using their own tooling. Their change summary:

```text
KMS key:            symmetric, single-region, rotation off
Key policy:         written from scratch, account administration only
Default encryption: key named by alias name
Lifecycle:          template rules, plus one extra rule that expires objects
S3 Inventory:       not configured yet
Bucket policy:      copied from the template
```

**Default encryption (fails the test).** The bucket has to name the key by key ARN. The dialog's **Test setup** check fails on an alias name, and equally on an alias ARN or a bare key ID.

**Lifecycle (fails the test).** Remove the extra rule. An added rule that expires objects fails **Test setup**, as does a missing required rule. Copy the template's rules and add none.

**Rotation (not tested).** Symmetric and single-region are right, but rotation must be on. Confirm too that the key sits in the bucket's account and region. For the key, **Test setup** confirms only that Anthropic can use it through Amazon S3.

**Key policy (not tested).** Use the template's policy. Besides account administration, it allows Amazon S3 to call `kms:GenerateDataKey` for this account and bucket, so that S3 Inventory can deliver its daily reports.

**S3 Inventory (not tested).** Copy the template's configurations before approval.

**Bucket policy (partly tested).** The test examines just the two statements that refuse other setups' roles, so compare the remainder with the template by hand.